**Beyond finding listings, what else can the ANJU plugin do?**

ANJU Singapore Property Search, a plugin in the Claude marketplace, teaches Claude to use ANJU's own tools for four further jobs. Claude can compare homes against each other, check HDB price history, check what's nearby, and check commute times. The price history is stated for HDB specifically, while the plugin's search covers HDB flats, condos, executive condos and landed houses in Singapore. These checks happen from the same conversation in which you search ANJU (anjuspace.com), so after finding a few homes to buy or rent you can ask Claude to compare them or look at the commute.